A startup's database-migration assistant gives the model a shell and an editor. It feels slow because the model checks the schema, the migration folder and the settings file in three separate turns. The team has started drafting a long planning protocol to speed it up.

For Claude Fable 5.1 on the Claude API, a single sentence addresses this. In coding loops where the next independent tool calls are implied by the task, Claude Fable 5.1 might send them one per turn. This nudge gets it to batch them, meaning request them together in one response:

```python
BATCH_NUDGE = (
    "First privately list what you need next; then request every item "
    "that doesn't depend on another's result in this one response."
)
```

The sentence belongs at the end of the current request, so the team adds it after the tool results each time they are sent back.